While writing a wrapper library, a software architect wonders how long the longest chain of lookups in Zoom's Windows meeting toolkit can be, and which features need it.

According to the singleton hierarchy guide in the partner-built Zoom plugin (Anthropic's knowledge-work-plugins GitHub repository), the Zoom Windows Meeting SDK is a tree of singletons with a maximum depth of Level 4, counted from the global factory functions in `zoom_sdk.h` at Level 0. Only two interfaces are tagged `[LEAF - MAX DEPTH]`. The first is `IBatchRequestContactHelper`, reached through `IAuthService` → `INotificationServiceHelper` → `IPresenceHelper`. The second is `IBatchCreateBOHelper`, reached through `IMeetingService` → `IMeetingBOController` → `IBOCreator`, in the breakout rooms branch.

Every other path in the guide's tree ends at Level 3 or above, so the architect's wrapper needs the four-step traversal for these two helpers alone.